**How to get oriented in Canopy, as its build plan lays it out**

These steps describe the intended behavior of Canopy, the JIRA-like project app specified in `prompts/canopy/BUILD_PLAN.md` in Anthropic's archived repository anthropics/riv2025-long-horizon-coding-agent-demo.

1. Start on the home dashboard, which is the landing page whenever no project is selected. It lists recent projects, issues assigned to you across all projects, a recent activity feed and quick stats. When no projects exist yet, a prominent "Create Project" call to action appears.
2. Switch projects from the selector in the header. Type in its search box to filter the list, or move with the arrow keys and press Enter. Recently viewed projects come first.
3. Search from the header with Cmd+K. The bar is fixed at 56px, sticky on scroll, and forest green (#1B4332) with white text; it also holds the Canopy leaf logo and your avatar menu.
4. Press "+ Create" to open the issue create modal. The notifications bell in the header is not yet functional, since the plan lists it as a placeholder for a future feature.
5. Reuse searches through saved filters, which have an icon on the right of the header. A filter stores a JQL-like query string, can be shared so all users see it, and can be marked favorite. One with a null `projectId` is global and not tied to a project.
6. Trace changes through the activity log. Each entry belongs to an issue and names the acting user, the action and a timestamp, plus, optionally, the field with its `fromValue` and `toValue`.